**`rbac_roles().permissions()` in the Anthropic Rust SDK**

`client.beta().organization().rbac_roles().permissions()` is a beta sub-resource in the Anthropic Rust SDK that lists the permissions of one RBAC (role-based access control) role. Its `list` method accepts `PermissionListParams` and sends `GET /v1/organizations/rbac_roles/{rbac_role_id}/permissions`. After the call is awaited, the type returned is `Page<BetaRbacRolePermission>`, a page whose items are role permissions.

```rust
// params: PermissionListParams
let permissions = client
    .beta()
    .organization()
    .rbac_roles()
    .permissions()
    .list(params)
    .await; // Page<BetaRbacRolePermission>
```